# Lint rules for code that builds mid-conversation tool changes

These rules suit a pre-send checker for Claude API requests that use the beta `inline-tools-2026-09-15`. Under that beta, a `tool_addition` block in an appended `role: "system"` message can define a tool in full (by value) or point to one declared in `tools` (by reference).

**L1. One name, one type of tool (error).** Track the tool type behind each name. Reusing a name for a different type of tool returns a 400.

**L2. All tools deferred (error unless excused).** When every tool has `defer_loading: true`, the API returns a 400 unless two things are both true: the request sends the `inline-tools-2026-09-15` header, and `messages` contains a `tool_addition` block.

**L3. Computer use or browser use inside a definition (error).** During the beta these two tools cannot be defined in a message. The suggested fix is to declare them in `tools` and add them by reference.

**L4. Duplicate `cache_control` (error).** The prompt caching marker may sit on the `tool_addition` block or within the definition. Flag any addition that has it in both.

**L5. `cache_control` on a deferred definition (error).** A definition with `defer_loading: true` never takes the marker.

**L6. Tool change after a paused assistant turn (error).** This beta keeps the existing placement rules, so a tool change may not directly follow a paused assistant turn.

**L7. Redundant beta header (notice).** If the request lists `mid-conversation-tool-changes-2026-07-01` next to `inline-tools-2026-09-15`, suggest dropping the older one. The newer header already covers changes by reference as well as by value, which also means the fix for L3 needs no second tool-change header.